`external_storage_not_available` is an HTTP 400 code from the Claude API's beta Create Workspace endpoint (`POST /v1/organizations/workspaces`). It reports that External Storage isn't available for this Workspace, so the only accepted storage type is `internal`, which means no External Storage for that purpose. The error's `message` gives the reason. Storage settings are part of `inference_data_privacy`, which requires `efs-2026-10-01` in the `anthropic-beta` header.